A schema mismatch, rare as it is, can show up in more than one form. Models later than Claude 5.5 can signal it with the stop reason `schema_enforcement_failed`, yet some streams finish with an API error in that case. The streams in question are on a message thread, which the Claude SDK tool runner (beta), the helper that automates tool loops, uses by default where message threads are available. If you prefer, you can run the runner with no thread at all.